**Q: Another team controls our DNS. Does that block publishing our Sign in with Claude app?**

It depends on whether your organization has already proven the domain. If it has, you don't need access to the DNS records. If it hasn't, you must be able to change the records for your homepage's domain, because publishing can ask you to add a TXT record there.

Two more homepage conditions apply before you publish an OAuth app for Sign in with Claude (beta). The homepage has to be set, either in the **Prove your domain** checklist step or on the **Appearance** tab in the Claude Console. It also has to be on a domain of your own, since a hosting service's shared domain doesn't qualify.